Does preview code for Claude Managed Agents (beta) have to handle a second announcement of the same event, or a late text fragment after the finished message? On a single stream connection it doesn't. Once the buffered event for an `id` has been delivered, that connection is done with the `id`, and the event is never announced twice there. This is the live previews ordering guarantee, which holds per connection: at most one `event_start` for each `event_id`, with the buffered event coming last.